**Q: What does a report from tres-rollup-review look like?**

The format depends on the mode. In Mode A, where the tres-rollup-rules skill of the TRES Finance plugin for Claude Code uses it as a pre-create gate, it returns one line per candidate, plus any overlap notes:

```
<#> <name>: PASS (<subtx>/<tx> sub-txs)
DROP — <reason>
FIX — <change>
```

In Mode B, the standalone review of submitted or pending rules, it produces one findings block per rule. Each block is a flat bullet list in which every bullet carries concrete evidence. Checks that found nothing are omitted, but the impact line is always included. A clean rule is reported as "Reviewed *<name>* (id <id>) — matches ~<count> sub-txs across ~<tx count> txs. No issues."